Data entry within 3-5 business days of a visit and query responses within 5 business days are example values, not fixed requirements; the actual timelines are `[X]` placeholders. Likewise, "Medidata Rave" and "REDCap" are only examples of an electronic case report form (eCRF) system, and Claude may state "TBD" instead of naming one. Sites reach the system through a web browser under role-based access control. These points form the electronic data capture guidance in Anthropic's clinical-trial-protocol skill (`anthropics/life-sciences`).